**Q: Can I send one request saying "book me a table on this site" and get the finished result back from Claude's browser use tool?**

One request only starts the work. The browser use tool (`browser_toolset_20260801` on the Claude Messages API) runs as an agent loop inside your application. A supported model such as `claude-opus-5-6` replies with calls to member tools, the individual browser actions like `navigate` or `left_click`. Your executor, meaning the code that drives your browser and produces tool results, carries them out, and you send the results in the next request. That cycle repeats until the model answers in text. Nothing runs on Anthropic's side, so both the browser and the loop are yours to operate. The tool isn't currently available in Claude Managed Agents.